Code that routes every `"refusal"` into the standard thread recovery path will mishandle one case on a Claude API message thread with threshold compaction (beta). When safeguards block the summary at the token trigger, the response stops with `"refusal"`, but the API has stored nothing from that request, so the normal handling after a refusal is the wrong path. A missing summary can also arrive with `stop_reason` set to `"compaction"`. What both cases share is a `compaction` block whose `content` is `null`, which is why your code should detect the block itself.